**Q: Getting 4733 from Zoom during OAuth login. What does it mean?**

Error 4733 is "Invalid authorization code". That definition comes from the token lifecycle guide in the OAuth skill of the partner-built Zoom plugin, which lives in Anthropic's knowledge-work-plugins GitHub repository. An authorization code is the temporary code that Zoom issues after a user clicks "Allow", and your app exchanges it for an access token. The guide gives two meanings for 4733: the code expired because its 5-minute lifetime ran out, or it was already used, since each code works only once. In both cases the listed action is the same. The user must re-authorize your app, which produces a new code.